**My session already exists and I forgot to give it a GitHub repo. I went looking for `sessions.resources.create` in the Python SDK, since everything else uses `create`. Where is it?**

The method is named `add`, not `create`. In the Python and TypeScript SDKs for Claude Managed Agents (beta), call `client.beta.sessions.resources.add`; in Go it is `client.Beta.Sessions.Resources.Add`. It maps to the AddResource operation:

```
POST /v1/sessions/{session_id}/resources
anthropic-beta: managed-agents-2026-04-01
```

AddResource attaches a resource to an existing session and takes two resource types, `file` and `github_repository`, so your repo fits. One condition applies: if the session runs in a self-hosted environment, both of those types are rejected. `memory_store` resources don't go through this call either, since they attach only when a session is created.